**Q: If `dontAsk` mode in the Claude Agent SDK denies prompts, can the agent do anything at all? And can my `PreToolUse` hook approve whatever I want?**

Plenty still runs in the `dontAsk` permission mode: most calls that match an allow rule, most calls that a `PreToolUse` hook approves, and calls that need no approval in `default` mode, such as file reads inside your working directories.

Your hook has limits, though. A `PreToolUse` hook returning `allow` doesn't approve a file-reading tool's read from a network path, a call to a tool marked `always_ask`, or a removal that Claude Code recognizes as targeting a critical path, such as `rm -rf ~`. Be aware that the check that recognizes these removals can miss some commands.